**Design note: what carries over when Claude runs on a cloud platform**

Anthropic is the data processor on the first-party Claude API (`api.anthropic.com`), Claude Platform on AWS, Claude Models on Google Cloud (Anthropic managed), and Claude in Microsoft Foundry. Two data handling arrangements are worth tracing across these platforms before a workload moves.

The first is legacy zero data retention (Legacy ZDR), in which Anthropic does not store prompts or responses at rest after returning the API response, except where needed to comply with law or combat misuse. Claude Platform on AWS and Claude Models on Google Cloud (Anthropic managed) share the data retention policy of the first-party Claude API, and both provide ZDR on request. Claude in Microsoft Foundry sets more conditions: Legacy ZDR goes to eligible customers who ask for it, and Anthropic has to approve.

The second is HIPAA readiness, for organizations that handle protected health information (PHI). On the Claude API it takes a signed Business Associate Agreement (BAA) and a HIPAA-enabled organization. With both in place, supported features can process PHI in support of the organization's HIPAA compliance. Only features listed as eligible in Anthropic's feature eligibility table count. On Claude Platform on AWS and on Claude Models on Google Cloud (Anthropic managed), coverage is limited to the eligible features that the particular platform supports, so check each feature against both conditions. Claude in Microsoft Foundry is an eligible service when you meet the HIPAA readiness requirements for Microsoft Foundry.

Before recording ZDR eligibility in a migration plan, confirm it against your contract terms or with your Anthropic account representative, since these hold the most up-to-date information.